# Experiment log: slimming a ticket-routing agent on the Claude API

**Goal.** Give Claude less to read. The Claude API offers three routes: trim the input, defer it, or make access to data efficient. This round covers trimming and deferring.

**Ground rule.** Every route edits `system` or `tools`. Changing either one partway through a conversation can restart the prompt cache, so each variant ships between conversations and running tickets finish on the configuration they began with.

**Variant A: prompt audit.** The agent's instructions, skills and tool descriptions were written for older models, so we run the `prompt-audit` subcommand of the `claude-api` skill. We do not assume the result is shorter. A tool with too thin a description can come back longer, so the diff is timed the same way as any other change.

**Variant B: tool search.** With tool search, definitions marked as deferred are kept out of the model's context, and Claude loads the ones it needs. A billing ticket would no longer carry the shipping tools. Expected gain: fewer input tokens. Possible cost: an added call, or tokens that reappear somewhere else.

**Variant C: skills.** Skills apply the same idea to instructions, which stay out of context until they are needed. The escalation procedure is the candidate. Possible cost: the model may use up turns fetching text that it formerly read inline.

**What we record for each variant.** Time to first token, whole-task time, number of calls, and routing accuracy on the eval.

**Keep-or-drop rule.** A lower input token count is not enough to keep a variant. The eval result decides.